# Code review: `handle_user_query` in the Claude and MongoDB RAG tutorial

The function below comes from the Claude Cookbook's MongoDB RAG tutorial of March 6, 2024, written with the Anthropic Python library. `client` is an `anthropic.Client`, and `vector_search` is the tutorial's helper that returns a list of matching MongoDB documents.

```python
def handle_user_query(query, collection):
    get_knowledge = vector_search(query, collection)
    search_result = ""
    for result in get_knowledge:
        search_result += (
            f"Title: {result.get('title', 'N/A')}, "
            f"Company Name: {result.get('companyName', 'N/A')}, "
            f"Company URL: {result.get('companyUrl', 'N/A')}, "
            f"Date Published: {result.get('published_at', 'N/A')}, "
            f"Article URL: {result.get('url', 'N/A')}, "
            f"Description: {result.get('description', 'N/A')}, \n"
        )
    response = client.messages.create(
        model="claude-opus-5-5",
        max_tokens=1024,
        system="You are Venture Captital Tech Analyst with access to some tech company articles and information. You use the information you are given to provide advice.",
        messages=[
            {
                "role": "user",
                "content": "Answer this user query: "
                + query
                + " with the following context: "
                + search_result,
            }
        ],
    )
    response_text = "".join(block.text for block in response.content if block.type == "text")
    return response_text, search_result
```

**Context building.** The loop starts from an empty string and appends one readable entry per document, ending each with a newline. Six fields are included, and `result.get(field, 'N/A')` substitutes `N/A` when a document lacks one.

**Placement of context.** Retrieved articles travel in the single user message, concatenated after the question. The request targets `claude-opus-5-5` and caps the generated response at 1024 tokens.

**Role.** The persona is set separately through the `system` parameter. It casts Claude as a Venture Capital Tech Analyst who has tech company articles and gives advice from the information supplied.

**Reading the response.** `response.content` is treated as a sequence of blocks. The code keeps only those whose `type` is `"text"` and joins their `text`, rather than picking a block by position.

**Return value.** Callers get two strings: the answer and the compiled search results, which lets them print the source information next to the answer.